**Q: My Messages API responses have never included `input_transformations`, so I assume none of my thinking blocks are being removed. Right?**

That conclusion isn't safe. The `input_transformations` array, which reports blocks that failed a binding check, is a beta feature of `POST /v1/messages` and requires this header:

```
anthropic-beta: thinking-binding-controls-2026-08-01
```

Without the header, the Claude API can still remove blocks from the prompt, but it won't report the removals. A missing field therefore tells you nothing about what the model saw.

Once you send the header, models that support extended thinking always return the array. If there is nothing to report, you get an empty array (`[]`) instead of a missing field.